A weather-analytics company wants Claude to build rainfall charts in a hosted workspace. The PHP developer prefers restricted network access there, yet the job involves installing a plotting library and reaching an MCP server that the team already uses.

Claude Managed Agents handles this in the `networking` block of a cloud environment, one whose config has `'type' => 'cloud'`. Setting the networking type to `'limited'` can be combined with two boolean flags, `allow_package_managers` and `allow_mcp_servers`:

```php
$environment = $client->beta->environments->create(
    name: 'rainfall-charts',
    config: [
        'type' => 'cloud',
        'networking' => [
            'type' => 'limited',
            'allow_package_managers' => true,
            'allow_mcp_servers' => true,
        ],
    ],
);
```

The config has two separate `type` keys: the outer one describes the environment and the inner one describes its networking. Both flags sit inside `networking`, beside `'limited'`.